After a week of delegating to an AI agent, a nonprofit's program coordinator has lost track of what it is working on now, what she set aside, and what is finished. In Claude Duet, Anthropic's proactive agent for work, the Tasks tab answers this. As of the December 10, 2026 release, it keeps all of Claude Duet's active, saved, and past tasks in one place. Tasks are a shared to-do list between the user and Claude, where she sees what is in progress and steers the work. Channels serve another purpose: they are where she talks about the work with Claude. To discuss a grant report she would use a channel, and to check its progress or steer it she would open the Tasks tab.